At a small manufacturing software company, Owen runs sessions that refactor a legacy codebase. They have no need to read web pages, and he has been pasting "please don't fetch anything from the web" into every prompt. He would prefer a setting.

His sessions run behind a self-hosted Agent Proxy, and the tool he wants gone is Claude's WebFetch tool. To turn it off, Owen adds `WebFetch` to `permissions.deny` in the managed settings that reach his sessions:

```json
{
  "permissions": {
    "deny": ["WebFetch"]
  }
}
```

Claude Code's sandbox settings don't do this job. Their lists, such as `deniedDomains`, apply to sandboxed shell commands, and WebFetch can still reach a host listed there when the proxy allows it. If Owen also wants a particular host out of reach for shell commands, he blocks it at the proxy and keeps runners under the runner egress rule.